A materials planner finds that two systems count the same part in different units, and she wants a single total for her weekly meeting. Adding the figures would give a number with no meaning.

The claude-for-manufacturing plugin in the anthropics/claude-plugins-official repository covers this in version 6 of its consolidated dataset contract. The contract defines the workbook that the `data-consolidate` skill emits, with one tab per entity. Under rule 5, differing units of measure are flagged, not silently summed. The `uom` column, which holds the unit of measure, is required alongside any `qty` and is never inferred.

Money gets the same pairing. An `amount`, meaning a standard cost, PO cost or sales price, must be accompanied by `currency`, an ISO 4217 code. The planner therefore sees each quantity with its own unit and a flag where the units differ.